Celsius or Fahrenheit: a `get_weather` tool defined for the Claude API has only these two choices for its temperature unit. Declaring the parameter as a plain string would not say so in the schema. When the valid values form a fixed set, the recommended practice is to spell them out in the property's definition inside `input_schema`, using the JSON Schema keyword `enum`.

```json
"properties": {
  "unit": {"type": "string", "enum": ["celsius", "fahrenheit"], "description": "Temperature unit"}
}
```